An agent design that relies on Agent Skills, programmatic tool calling, or the MCP connector will not carry over to the Claude offering that Google runs on Agent Platform. The same holds for one built on Claude Managed Agents, or on any of three server-side tools: advisor, web fetch, and code execution. Web search and web fetch are easy to confuse here, since the first is available and the second is not. All of these exclusions apply to Claude Models on Google Cloud (Google managed).